When a company that an equity research team already covers reports its quarterly results, the team may need a professional update report written to institutional standards, in the format of JPMorgan, Goldman Sachs or Morgan Stanley. Anthropic provides a skill for producing that kind of document. It is called earnings-analysis, and it ships inside the earnings-reviewer agent plugin in the anthropics/financial-services repository on GitHub.